`sessions.create()` in Claude Managed Agents (beta) needs no roster argument to start a multiagent session. The roster, meaning the list of agents that a coordinator can delegate to, is resolved from the coordinator agent's own config, where it was saved in the `multiagent` field. The session only points at the coordinator by ID. In the Python SDK:

```python
session = client.beta.sessions.create(
    agent=orchestrator.id, environment_id=env.id, async_tools={"type": "enabled"},
    budget={"type": "limit", "max_list_cost": {"amount": "2500", "currency": "USD"}},
)
```

Here `orchestrator` is the coordinator, no subagent IDs are passed, and the budget amount is in cents ($25).